Claude Ship is a set of three agents, available on Team and Enterprise plans, that help a team get its GitHub pull requests ready to merge. Code Review looks for problems, PR Steward works on feedback and failing checks, and Claude Approvals checks each pull request against an approval policy that the team writes. Working together, they can carry a pull request through review, fixes, and an approval decision without someone managing every step by hand. The organization's settings and its GitHub branch rules determine what merges. Code Review is generally available, while PR Steward and Claude Approvals are in public beta.